**Case study: an easy follow-up after a hard question**

A budgeting app written with the Python SDK sends a hard opening question to Claude Opus 5.6, then an easy one. Both Messages API requests use adaptive thinking, where Claude chooses how much to reason, and share one list:

```python
client = anthropic.Anthropic()
messages = [{"role": "user", "content": "Split $2,400 rent among three rooms of 10, 14 and 16 square meters."}]

first = client.messages.create(
    model="claude-opus-5-6",
    max_tokens=16000,
    thinking={"type": "adaptive"},
    messages=messages,
)

messages.append({"role": "assistant", "content": first.content})
messages.append({"role": "user", "content": "Round each share to whole dollars."})

second = client.messages.create(
    model="claude-opus-5-6",
    max_tokens=16000,
    thinking={"type": "adaptive"},
    messages=messages,
)

for block in second.content:
    if block.type == "text":
        print(block.text)
```

Because the assistant turn holds the complete `first.content`, thinking blocks and all, Claude retains its earlier reasoning about the split. Those retained blocks count as input, and thinking block clearing can free the space if the conversation runs long.

The developer wants the second request to be lighter and weighs several options. Disabling thinking for it has two drawbacks. Just a few models permit turning thinking off, with lower effort being the better first move, and a change of thinking type between requests makes cached messages miss. Prefilling the reply or forcing a tool call is no cleaner, since either one skips thinking or returns an error.

Two options remain. Effort sets how readily and how deeply Claude thinks: down for routine requests that are slow or costly, up for shallow answers. Steering from the prompt fits when only one turn is hard or routine. Since just this follow-up is easy, the developer steers from the prompt and leaves `thinking` identical in both calls.